Of four thousand employees at a furniture manufacturer, a reviewer cares about two buyers whose Claude work ran in the cloud. The developer supporting her downloads everything and discards most of it.

The Compliance API, available here because the manufacturer is a Claude Enterprise organization, can narrow the request. Its remote session endpoints return sessions that ran in the cloud in Anthropic-managed environments:

```
/v1/compliance/apps/sessions/remote
```

The developer first calls List organization users to get the two buyers' user IDs, then filters the remote session list with those IDs and retrieves the matching transcripts. Listing organization-wide needs no IDs at all. Calls use a Compliance Access Key with the `read:compliance_user_data` scope, and the endpoints are read-only. The filter belongs to the remote list alone; the list of local sessions, which ran on users' machines, has no user filter.